**The progress-update prompt for Claude Opus 5.6**

The progress-update prompt is system prompt text that gets Claude Opus 5.6 to state its plan before acting. It addresses agentic coding, where this model can begin calling tools without first telling the user what it intends. The text also requests short updates at major points in the work:

```text
Before you start, tell the user in a sentence or two what you plan to do. While you work, give the user a short update alongside your next tool call whenever you start a major new part of the work, change your plan, or launch something slow.
```